**Q: I'm new to this. Apart from transactions, account summaries and credit scores, does the OnePay integration for Claude have anything for earnings, savings or rewards?**

It has tools named for all three. The OnePay listing in the Claude marketplace includes two tools with `atwork` in the name, `get_atwork_earnings` and `get_atwork_instapay_availability`. On the savings side it lists `get_savings_goals` and `get_pay_autosave_enrollment`. For rewards there is `get_rewards_conversion_rates`, which appears in the list next to `get_rewards_summary`. All of these belong to the 20 tools that the OnePay integration lists for Claude.